A developer of a bookkeeping tool for freelancers has a connector in Claude and needs his authorization server to tell who wants the usual login form and who wants to use a Claude account. With connector sign-up, part of the signing in with Claude beta, the signal is one parameter.

A person who picks **Continue with Claude** in the dialog box causes Claude to include `idp_hint=claude` in its request:

```text
https://auth.example.com/authorize?response_type=code&client_id=CLAUDE_CLIENT_ID&...&idp_hint=claude
```

`CLAUDE_CLIENT_ID` is the client ID that the bookkeeping server uses for Claude. The hint asks the server to skip its login form and sign the person in with Claude. When the person picks **Use a different login**, the request arrives without the parameter, so the server can branch on whether `idp_hint=claude` is present.